**Q: I figured I'd add the wait tool to `tools` only once Claude starts an async call. Will that work on a message thread?**

No, it has to be there from the start. On a Messages API message thread (beta header `message-threads-2026-08-12`), the first request carries `"thread": {"type": "create"}` along with the full `messages`, `system` and `tools`. Later requests carry `"thread": {"type": "continue", "previous_message_id": "<previous response id>"}` and only the new messages. A continue request can't include `tools`: sending the field, even as `null`, returns a 400. So if your conversation uses async tools, declare the wait tool, which is part of the async tools feature, in `tools` on the create request. You can't add it through a continue request later.